Three causes remain worth checking after a developer has lifted the `#zmmtg-root` container above the app and a Zoom Meeting SDK web meeting still shows nothing. Global CSS resets can break Zoom's layout. A Component View container can be hidden with `display:none` or collapsed to `height: 0`. The camera permission can have been denied, or no video started. The Meeting SDK troubleshooting guide in the partner-built Zoom plugin for Claude lists these as further explanations for a persistent "black screen".